**My code checks whether `transparency_log_leaf_index` is null to detect events without a log entry. Good enough?**

Not if the check assumes the key exists. On the Compliance API Activity Feed (`GET /v1/compliance/activities`), an event that has no leaf, meaning no entry in the Access Transparency transparency log (beta), omits the key entirely. It is not served as `null`.

Add handling for the missing key, and keep your `null` branch too. A robust verifier gives both situations identical treatment and reads either one as an event with no leaf. Activity types other than `anthropic_access` and `cmek_preserve` never have the key.